Hundreds of old wiki pages need converting, and an agent on `claude-opus-5-6` opens and rewrites them one at a time. The developer wants finished pages to leave the prompt early, after 30,000 tokens, with only the last few file operations still visible. A first attempt wrote those limits as plain numbers.

Tool result clearing, a beta context editing strategy on the Claude API, expresses both limits as objects with a `type` and a `value`. In Python:

```python
response = client.beta.messages.create(
    model="claude-opus-5-6",
    max_tokens=4096,
    messages=history,
    tools=[{"type": "text_editor_20250728", "name": "str_replace_based_edit_tool"}],
    betas=["context-management-2025-06-27"],
    context_management={
        "edits": [
            {
                "type": "clear_tool_uses_20250919",
                "trigger": {"type": "input_tokens", "value": 30000},
                "keep": {"type": "tool_uses", "value": 3},
            }
        ]
    },
)
```

With `history` as the conversation so far, `trigger` starts clearing when the prompt exceeds 30,000 input tokens, and `keep` leaves 3 tool uses in place afterward, oldest removed first. Async tool calls answered with `status: "running"` are never cleared.